**Q: Could someone paste a working curl command for deleting a plugin from a Claude Enterprise organization?**

This calls the Plugins API's Delete Plugin endpoint:

```bash
curl https://api.anthropic.com/v1/organizations/plugins/$PLUGIN_ID \
    -X DELETE \
    -H 'anthropic-version: 2026-10-21' \
    -H "Authorization: Bearer $ANTHROPIC_API_KEY"
```

Set `PLUGIN_ID` to the Plugin's ID, which starts with `plugin_`. `ANTHROPIC_API_KEY` must hold an Admin API key with the `write:plugins` scope. The command sends `anthropic-version`, which is required when the optional `anthropic-beta: ce-plugins-2026-09-01` header is left out.

The command permanently deletes the Plugin and all of its versions, and it works only for a Plugin in a `manual` marketplace. One synchronized from a repository returns a 400.